A platform team at a publishing company tests each Claude Code release against its internal scripts before rollout. The newest one it has tried is 2.1.345, yet some developers are already running later builds.

The `requiredMaximumVersion` setting names the newest Claude Code version that an organization allows to start. It belongs in managed settings, the settings the organization deploys. This `managed-settings.json` blocks startup on versions above 2.1.345:

```json
{
  "requiredMaximumVersion": "2.1.345"
}
```

When the running version is newer than that ceiling, Claude Code exits at startup and tells the user to install an approved version through the organization's approved method. The setting requires Claude Code v2.1.163 or later. Outside managed settings, Claude Code ignores the key without a warning, so putting it in a project's settings does nothing.